A developer of an invoice-extraction service has months of eval output in CSV files, one per prompt version. His workaround is a shell script that copies and renames everything to imitate the folder structure that the report builder reads.

The hillclimb report has a direct route for data that is not laid out like `.claude/hillclimb/<flow>/`. He writes a custom adapter, which is a function that reads whatever data exists and returns a dict matching the hillclimb state schema (v2). He then calls the renderer directly on that dict:

```
render.render(state)
```

Here `state` is the value his function returned. The script `build-report.mjs` contains the one-liner for this call.

For the invoices, his function lists each graded field under `metrics` and each CSV file as an entry in `variants`, baseline first. Each invoice case goes in `examples` with its `id`, `prompt` and `results`. The copying script is no longer needed.